# Three Callers in One TypeScript Service: A Tracing Decision for Each Claude Request Path

Consider a service that reaches the Claude API by three routes. Each route needs a different OpenTelemetry decision. In what follows, a span is one recorded operation and a trace is the tree that related spans form.

**Route one: a session message that should appear under the service's own trace.** This route uses the Anthropic TypeScript SDK. Make the call from within an application span, and the tree reads application span, SDK span, API span, from the outside in. For a session event, which is sent through the SDK's beta namespace, await the send inside the callback:

```typescript
await tracer.startActiveSpan("summarize_issues", async (span) => {
  try {
    await client.beta.sessions.events.send(session.id, {
      events: [{ type: "user.message", content: [{ type: "text", text: "Summarize the open issues" }] }],
    });
  } finally {
    span.end();
  }
});
```

Here `tracer` is `trace.getTracer("my-service")`. The nesting relies on a context manager registered with `context.setGlobalContextManager`.

**Route two: a frequent background call that only clutters the traces.** Give it a separate client. The constructor's `openTelemetry` option takes `false` to turn tracing off, while other clients can pass a configuration object in the same position.

```typescript
const quietClient = new Anthropic({ openTelemetry: false });
const client = new Anthropic({
  openTelemetry: { tracerProvider: provider, traces: { contentMode: "content" } },
});
```

**Route three: a legacy module that uses a different HTTP client.** No SDK is involved, so the module links API spans to the service's traces by injecting the active span's trace context into the headers it is about to send. It needs `@opentelemetry/core` and `@opentelemetry/api`:

```typescript
new W3CTraceContextPropagator().inject(context.active(), headers, defaultTextMapSetter);
```